**Is `cma-filesync` a one-time build?**

*I'm writing the upgrade runbook for our self-hosted Claude Managed Agents cluster on Kubernetes. We built the `cma-filesync` image when we enabled file copying. I figured we could skip it from now on.*

Keep it in the runbook. Once copying (part of the Files API preview) is on, every upgrade requires building that image again from the new release's archive. Sandbox pods can't start when it's missing.

Run the build from the top directory of the new archive, with `$REGISTRY`, `$TAG`, and `$PLATFORM` set as for your other images:

```bash
docker buildx build --platform "$PLATFORM" -f kubernetes/filesync/Dockerfile -t "$REGISTRY/cma-filesync:$TAG" --push .
```